**Q: I wrote a skill for Claude Code, asked a question, and watched Claude pick it up. So it works and I can ship it?**

You've confirmed less than you think. A trigger proves that Claude found the skill. It says nothing about whether the skill did what you meant it to do. Treat these as two distinct measurements. The first is invocation: does Claude call the skill on the prompts where it should? The second is output: when the skill does run, does the result match what you expect? Checking them separately shows you which of the two needs work. A baseline comparison, running realistic prompts in fresh sessions with the skill on and then off, is the check for both.